# Case study: three environments, three issuer registrations

An example company calls the Claude API from three places using Workload Identity Federation, and it registers an issuer for each. The `jwks` field of each issuer determines how Anthropic gets the JWKS, the public keys that verify JWT signatures.

**GitHub Actions pipelines.** This provider serves a standard OIDC discovery document on the public internet, so the default type, `discovery`, fits. Anthropic reads `<discovery_base or issuer_url>/.well-known/openid-configuration` and then fetches the JWKS named by `jwks_uri`. Most managed providers support this mode, including EKS, GKE, Cloud Run and Entra ID. The optional `discovery_base` is needed only when the discovery URL differs from `issuer_url`.

**An in-house identity provider.** It has no discovery document, but its JWKS is publicly reachable:

```json
{ "type": "explicit_url", "url": "https://auth.example.com/keys" }
```

Anthropic fetches that one address. It treats `issuer_url` as a string to compare with `iss` and never connects to it. The host's certificate comes from a private CA, so the team adds the optional `ca_cert_pem` string, which `discovery` and `explicit_url` both accept.

**A self-managed Kubernetes cluster.** Its issuer URL is cluster-internal, which is a case for `inline`:

```json
{ "type": "inline", "keys": [...] }
```

Anthropic sends no outbound request for this issuer. The same mode serves air-gapped environments and teams wanting explicit control over rotation. In return the team gives up automatic key refresh and must update the keys itself.

None of the registrations mixes fields, because `discovery_base`, `url` and `keys` are mutually exclusive and each goes with one type.